# Questions to ask after changing the model or provider behind Claude Code

**Will I have the same tools as before?**
Not necessarily. Provider, platform, and settings together determine the tool set. Type `What tools do you have access to?` in the running session and Claude summarizes them conversationally. The `/mcp` command gives the exact names of tools that come from MCP servers.

**Is web search still there?**
The built-in WebSearch tool is absent on Amazon Bedrock. It is available on Microsoft Foundry, the Claude API, Claude Models on Google Cloud (Anthropic managed), and Claude Platform on AWS. On Google Cloud's Agent Platform the model matters: WebSearch works with Opus 4, Sonnet 4, Haiku 4.5, and later models.

**Why does overwriting a file now fail with an error?**
Check which model you switched to. With Claude Opus 4.6, Claude Haiku 4.5, and older models, the Write tool overwrites an existing file only after Claude has read that file in the current conversation. A Write to an unread existing file fails. Asking Claude to read the file first meets the requirement.

**What name do I use for the advisor tool in my hooks and permission rules?**
None exists. The advisor is a server tool, one that the API runs and that Claude Code itself doesn't implement, so neither hook matchers nor permission rules can refer to it.